Last week a bakery owner spent two evenings finishing his June books, and he dreads going through it all again just to get a tax estimate. With the tax-prep skill in Anthropic's small-business plugin, he should not have to. The skill instructs Claude: "Do not re-close a month that is already closed. Verify it and move on." A month counts as closed when it is reconciled, has no open flagged items and has its packet produced. For such a month, Claude confirms that the reconciliation stands, confirms that nothing was posted after the close, and reports this in one line. The skill's sample wording is "March through June are already closed and still reconcile. Moving to the estimate." When only some months are finished, Claude closes the open ones through the `month-end-prep` skill and verifies the rest.